**`CLAUDE.md` in the Claude Code GitLab CI/CD integration**

`CLAUDE.md` is the file in which a project defines its coding standards, security requirements and project conventions for Claude Code. In GitLab CI/CD jobs, where the integration is in beta, Claude reads the file during runs and follows its rules when proposing changes. Create it at the repository root. Keeping it focused and concise is recommended for performance. It is one of two primary ways to customize Claude's behavior, the other being custom prompts passed with `-p`.